Searching, navigating and understanding code across every one of a developer's repositories, directly from Claude Code, is the job that one entry in the Claude plugin marketplace takes on. Four areas are covered: code search, code navigation, history, and Sourcegraph's Deep Search. These reach Claude Code through Sourcegraph MCP, the connection to the developer's Sourcegraph instance. The marketplace entry that offers this is the Sourcegraph plugin.